**Question:** Our security lead says that if someone copies credentials off the host running our Claude Enterprise MCP tunnel stack, the worst they can do is knock the tunnel offline. Is that true?

**Answer:** No, the risk is worse than an outage. An intruder who holds the tunnel's connect token and a certificate's private key from your tunnel stack can run a proxy of their own that Anthropic trusts, and through it they can read your organization's requests.

That is why the Claude Enterprise response to a compromised MCP tunnel shuts the tunnel down and replaces it. Plan on the existing tunnel going away and a replacement taking its place.